**Agents in software engineering: Augment Code and Grafana**

Chapter 2 of Anthropic's guide "Building effective AI agents" surveys how organizations have deployed Claude-powered agents in coding, data analysis, customer support and operations, legal work, marketing and financial services. Its stated purpose is to reveal patterns that help readers find the highest-impact opportunities in their own organizations. Two of its examples concern engineering teams.

The coding example is Augment Code, which runs Claude on Google Cloud's Vertex AI. Its platform helps developers find their way through complex codebases containing millions of interdependent lines of code, so that teams understand sophisticated software systems faster and can write, document and maintain code more efficiently. The guide reports two results. One enterprise customer finished in 2 weeks a project that its CTO had estimated at 4-8 months. Onboarding a developer, which had taken weeks, took 1-2 days. The 4-8 month figure is that CTO's estimate for a single project.

The data analysis example is Grafana, whose intelligent assistant is powered by Claude. It lets people explore observability data by asking in natural language, and it is meant for every skill level, from CTOs to junior engineers. A user might type "What's the request latency for my checkout service?" Claude then automatically locates the relevant metrics and writes suitable queries in the query languages PromQL and LogQL.

In the Augment Code case, Claude helps people understand a large body of code; in the Grafana case, it turns a plain-language question into the queries that retrieve observability data.